**How an MCP host might skip confirming every tool call**

Running a tool without a confirmation prompt on each call is one thing a Model Context Protocol host can choose to do once it learns that the tool merely reads data, such as weather information fetched from an outside service. The server passes this knowledge through tool annotations. Nothing guarantees that they are accurate, because they are only hints, and trust in the server is the condition for a host to depend on them.